**Q: Same prompt, higher token count after moving from Claude Haiku 4.5 to Claude Haiku 5.5. Bug?**

Not a bug. A tokenizer is what splits text into the tokens that are counted, and Claude Haiku 5.5 uses the newer one shared with Claude 4.7 and later models. Identical text comes out at approximately 30 percent more tokens than on Claude Haiku 4.5, with the exact increase depending on the content. Request and response shapes don't depend on the tokenizer, but token-based numbers do. Recount your prompts against Claude Haiku 5.5, then revisit your `max_tokens` values and cost estimates instead of reusing the Claude Haiku 4.5 figures.